A fitness studio's developer, Tomás, wants each class member's camera to appear on screen once that member actually turns it on. He is writing a Windows client on the Zoom Video SDK and needs the right place and the right check.

The Zoom plugin in Anthropic's knowledge-work-plugins repository gives the pattern. Handle `onUserVideoStatusChanged`, loop over the user list it delivers, and test each user's video status through their raw data pipe, obtained with `GetVideoPipe()`. Only when `isOn` is true does the app subscribe that user's canvas, the SDK-rendered video surface, to a window handle:

```cpp
void onUserVideoStatusChanged(..., userList) {
    for (auto user : userList) {
        if (user->GetVideoPipe()->getVideoStatus().isOn) {
            user->GetVideoCanvas()->subscribeWithView(hwnd, ...);  // Works!
        }
    }
}
```

Waiting for this status change matters because subscribing earlier, at `onUserJoin`, can fail with error 2 while the video is not ready.